**Q: Which authorization server metadata fields do I edit for Claude Managed Agents workload authorization grants?**

Two fields, one of them optional. Workload authorization grants are the beta JWTs that Anthropic exchanges at your token endpoint so that an agent in Claude Managed Agents can reach your MCP server.

- Add `urn:ietf:params:oauth:grant-type:jwt-bearer` to `grant_types_supported`.
- Optionally, add `urn:ietf:params:oauth:grant-profile:wag` to `authorization_grant_profiles_supported`, which advertises that you support these grants.

The relevant part of the metadata then contains these values, alongside whatever you already list:

```json
{
  "grant_types_supported": ["urn:ietf:params:oauth:grant-type:jwt-bearer"],
  "authorization_grant_profiles_supported": ["urn:ietf:params:oauth:grant-profile:wag"]
}
```